**Q: What does client-side pruning of tool results look like in Python for a Claude API agent loop?**

The Claude Cookbook's pattern deep-copies the messages, finds each `tool_result` block in user messages whose content is a list, and replaces the block's `content` with whatever your `summarize` function returns:

```python
import copy

def prune_tool_results(messages, summarize):
    pruned = copy.deepcopy(messages)
    for m in pruned:
        if m["role"] == "user" and isinstance(m["content"], list):
            for block in m["content"]:
                if block.get("type") == "tool_result":
                    block["content"] = summarize(block["content"])
    return pruned

def keep_extract(content):
    if len(content) < 2000:
        return content
    rows = content.count("\n")
    return f"[claims ledger: {rows:,} rows reviewed; full listing dropped after use]"

messages = prune_tool_results(messages, keep_extract)
```

`keep_extract` leaves small results alone and collapses a large ledger to one line. This code doesn't touch thinking blocks. On models with a preserved thinking check, you must also drop the thinking blocks after an edited result, or the request can be rejected.